**Q: Zoom Video SDK, Windows. Which callbacks deliver raw audio?**

Raw audio arrives through callbacks on `IZoomVideoSDKDelegate`, the delegate interface that your class derives from. `onMixedAudioRawDataReceived` delivers the combined audio of all participants. `onOneWayAudioRawDataReceived` delivers audio from one specific user, whom it identifies with an extra `IZoomVideoSDKUser*` argument. Both hand over the audio as an `AudioRawData*`. The Zoom plugin's Raw Audio Capture example, in Anthropic's knowledge-work-plugins repository, overrides them with these signatures and says the per-user callback requires special setup:

```cpp
void onMixedAudioRawDataReceived(AudioRawData* data) override {
    // All participants mixed together
    // Best for recording entire session
}

void onOneWayAudioRawDataReceived(AudioRawData* data,
                                   IZoomVideoSDKUser* user) override {
    // Audio from specific user
    // Best for transcription per speaker
}
```